**Q: I'm building admin tooling in Ruby for a Claude Enterprise org. Which SDK release covers per-user costs, roles, plugins and spend limits?**

Start from Anthropic Ruby SDK 1.75.0 (2026-09-30). In that release the Organization API endpoints became generally available, and the Admin API gained:

- Claude Enterprise analytics, spend limits, and RBAC (role-based access control) groups and roles
- per-user usage and cost reports in the analytics
- Plugins and Plugin Marketplaces

Version 1.75.0 also made it possible to remove a plugin's org-wide installation setting. Listing spend limits took one more release: 1.76.0, published the same day, added the list spend limits endpoint. If your tool enumerates spend limits, use 1.76.0 or later.